Building a subagent roster in the Claude Managed Agents beta means listing up to 20 entries in the agent's `multiagent_20261001` config. One entry might be the plain ID `"agent_abc123"`. Another might be the object `{"type": "agent", "id": "agent_def456", "version": 4}`, from which `version` can be dropped. A third form is `{"type": "self"}`. The forms can be mixed in a single list. That list is optional, it is available on `subagents` and on `workflows` when they are enabled, and its name is `predefined_agents`.